**`repository_read_only` (Claude Tag API)**

`repository_read_only` is a status `400` error from the Claude Tag API, a beta for Claude Enterprise organizations only. A Bundle has two repository lists: `repositories` for write access and `read_only_repositories` for read-only access. The error means that the request sent only `repositories`, and an added entry covers a repository that the Bundle holds as read-only.

```text
repositories: an entry would raise read-only access that the bundle grants; send `read_only_repositories` too; `details.repositories` lists each one
```

To give write access, send both lists. To keep read-only access, drop the entries named in `error.details.repositories`.